**Q: My dashboards always join Claude Code's permission-wait and execution spans back to the parent just to get the tool name. Is that still necessary?**

Not from Claude Code v2.1.346 onward. In its OpenTelemetry traces (beta), both spans now repeat identifying values from their parent `claude_code.tool` span:

- `claude_code.tool.blocked_on_user`, which measures the wait for a permission decision, carries `tool_name`, `tool_name_safe`, `tool_use_id` and `gen_ai.tool.call.id`.
- `claude_code.tool.execution`, which measures running the tool body, carries `tool_name` and `tool_name_safe`.

Here `tool_name_safe` is the tool name without user-chosen names, and `tool_use_id` identifies the individual call. You can group wait time or run time by tool directly. Keep the parent join for installations older than v2.1.346, which don't add these copies.